**I assumed `group_updated` only fires when an admin edits a group by hand. Is that right?**

No, it covers more than manual edits. In the Compliance API, `GET /v1/compliance/activities` returns a `group_updated` activity whenever a group was updated, and the change can come from an RBAC (role-based access control) admin or from SCIM provisioning. So a `group_updated` entry doesn't by itself prove that a person made the change. To see which group was touched, read `group_id`, which carries the tagged ID of the updated group. You can list only these events by filtering on the type:

```
GET /v1/compliance/activities?activity_types[]=group_updated
```